**`anthropic-efs-transcripts-check`: what can it do?**

It is the source identity (the session label) that the setup check uses on the transcripts role of an Enterprise Frontier Safeguards (EFS) customer-held S3 bucket. Every S3 grant tied to it stops at `transcripts/test-setup/*`. Within that prefix it has:

- `s3:PutObject`, only with SSE-KMS (`aws:kms`), the ARN of the stack's KMS key and `If-None-Match` on the request (`SetupCheckWritesItsProbe`)
- `s3:ListBucketVersions` (`SetupCheckListsItsProbe`)
- `s3:DeleteObject` and `s3:DeleteObjectVersion` (`SetupCheckRemovesItsProbe`)

The check can therefore write a probe object, list its versions and remove it. Objects elsewhere under `transcripts/` are outside these grants.